Which ID comes first when detaching something from a Managed Agents session in PHP? The resource's ID does, even though the related `add` and `list` calls begin with the session ID. The session is identified afterward through the named argument `sessionID:`. This ordering applies to `$client->beta->sessions->resources->delete()` in the beta namespace of the Claude PHP SDK.

```php
$resource = $client->beta->sessions->resources->add(
    $session->id,
    type: 'file',
    fileID: $file->id,
);

// Detach it again
$client->beta->sessions->resources->delete($resource->id, sessionID: $session->id);
```